**Q: My Claude Code scheduled task says its repository or branch wasn't available, but the repo definitely still exists on GitHub. So the warning must be wrong?**

A repository can exist and still produce this warning. For "The last run didn't start because its repository or branch wasn't available.", work through three checks:

1. On GitHub, confirm that each repository in the task has the branch the run starts from.
2. Confirm that your GitHub access covers each repository.
3. Reconnect GitHub if your connection expired.

A cloud scheduled task can include more than one repository, so apply the first two checks to every one of them. The warning appears under **History** and clears once a later run starts.